`claude.exe` is the binary subpath in the TypeScript Agent SDK's Windows platform package. It matters when you embed the Claude Code binary as a file asset in an executable compiled with `bun build --compile` for Windows. The import then ends in `claude.exe` rather than the `claude` used for macOS on Apple Silicon:

```typescript
import binPath from "@anthropic-ai/claude-agent-sdk-win32-x64/claude.exe" with { type: "file" };
```